The Paybooc plugin in the Claude marketplace has stated limits. It does not sell products, it does not process payments, and it does not look up prices. Its input requirement is small: a product name is all it needs. Its role is to provide Paybooc Shopping Rewards links and reward rates for partner online stores.